Saving Claude's request is the first thing a connector's authorization server does in sign-up with Claude, a beta service. Claude's request is the authorization request that asks for access to the person's account with your product. Validate it as you would any other authorization request. Then generate a new random value and store the request, together with the current time, in the browser session under that value. Your pages carry the value along, which stops two open tabs from getting mixed up with each other.